**Q: Why bother automating status emails to outside firms? What's the case for the oc-status skill?**

The oc-status skill in Anthropic's litigation-legal plugin (repository anthropics/claude-for-legal) gives its own reasoning: writing the same status-request email to outside counsel every week across 5–15 matters is "mechanical cognitive tax." It points to three things that stay consistent. The content for each matter covers status, decisions pending and a budget check. The audience is the lead partner at the outside firm. The tone follows the house style for directives to outside counsel. Because those elements repeat, the skill takes on drafting all of the emails, while counsel keeps the job of reviewing them and sending them.